**Q: Now that Claude's PHP SDK has a class per role, I can drop the `'role'` key from my message arrays, right?**

No, keep it. In the PHP SDK for API version `2026-10-21`, messages written as arrays are untouched by the per-role split of `MessageParam`, and they still need their `'role'`:

```php
['role' => 'user', 'content' => 'Hello, Claude']
```

Write the role as a string. A `Role` enum case in the array still works, but PHPStan now reports it.

To avoid stating the role, use the per-role classes, as in `UserMessageParam::with('Hello, Claude')`. `UserMessageParam`, `AssistantMessageParam`, and `SystemMessageParam` are in the `Anthropic\Messages` namespace, and their beta versions, such as `BetaUserMessageParam`, are in `Anthropic\Beta\Messages`.